Searching a Claude feature's documentation page for the word "mantle" turns up nothing, and a developer building a pharmacy stock-reorder helper assumes the feature must be missing on their platform. The helper calls Claude in Amazon Bedrock through the `bedrock-mantle` endpoint.

An empty search for that word proves nothing, because the naming differs. Each Claude Platform feature page has an Availability section, and there the `bedrock-mantle` endpoint is simply called "Amazon Bedrock".

To check a feature that appears in neither the supported highlights nor the unsupported list for `bedrock-mantle`, find it in the Features overview, open its page, and go to Availability. Whatever is stated there for "Amazon Bedrock" is the answer for Claude in Amazon Bedrock.